**Keeping unfinished file tools away from a Claude connector's users**

Until a developer is ready to launch file uploads or downloads, the connector's file tools should be visible to test accounts alone. The reason is scope: any user of the connector who has file transfers (built on an experimental MCP extension) is covered by its approved hosts, the file storage hosts that Anthropic has cleared. Getting those approved hosts also has an order to it, since an unlisted Claude connector must be submitted to the Connectors Directory before host approval is requested.